Two messages reach a help desk technician within an hour, both about a company's embedded Zoom meetings. One user quotes "signature expired," and the other quotes "Joining meeting timeout." He wants to know whether to file them together.

According to the Meeting SDK triage intake in the Zoom plugin, a partner-built Claude plugin in the anthropics/knowledge-work-plugins repository, they belong in different symptom buckets. The signature/auth bucket covers "Invalid signature", "signature expired" and "invalid parameter". The web environment bucket covers "Joining meeting timeout", "organization disabled access", "SharedArrayBuffer" and "gallery view".

The technician files the first report under signature/auth and the second under web environment. The intake says to pick one bucket for a Zoom Meeting SDK symptom, and these are two of four; the remaining buckets are UI/customization and media.